# Worked example: running a Python script through the Bash tool in the Claude Agent SDK

A CEO wants quick financial metrics, and a script that computes them already exists. The Claude Cookbook tutorial "The chief of staff agent" (September 12, 2025) solves this with the Bash tool, which lets an agent, among other things, run Python scripts directly. Scripts bring procedural knowledge, complex computations, data analysis and integrations that go beyond the agent's native capabilities. Processing data files, running financial models and generating visualizations all suit it.

**Preparation.** The script, `simple_calculation.py`, performs quick calculations for runway, burn rate and quarterly metrics. It lives in `chief_of_staff_agent/scripts`, within the agent's reach. The agent also needs context on what the script is and how to call it. Because this one serves the main agent, that context belongs in `CLAUDE.md`, the project's persistent instruction file. Context for a subagent's script would go in that subagent's MD file instead.

**The run.** The Python code imports the SDK's two classes and selects Opus 5.5, which the tutorial picks for its superior planning and reasoning capabilities.

```python
from claude_agent_sdk import ClaudeAgentOptions, ClaudeSDKClient

MODEL = "claude-opus-5-5"

messages = []
async with ClaudeSDKClient(
    options=ClaudeAgentOptions(
        model=MODEL,
        allowed_tools=["Bash", "Read"],
        cwd="chief_of_staff_agent",
        setting_sources=["project"],
    )
) as agent:
    await agent.query(
        "Use your simple calculation script with a total runway of 2904829 and a monthly burn of 121938."
    )
    async for msg in agent.receive_response():
        messages.append(msg)
```

**Reading it.** `allowed_tools` lists `"Bash"` and `"Read"`, and `cwd` points to the subdirectory where the agent is defined. The prompt identifies which script to use and gives both input values in plain language.